Last week someone refactored how a freight-quoting agent assembles its prompts for the Claude API. The cache markers still look right in the diff, yet nobody knows whether prompt caching survived.

Usage numbers answer that; code review does not. On a warmed-up loop, `cache_read_input_tokens` should dominate regular `input_tokens`. `cache_creation_input_tokens` should be about one turn's worth, not the size of the whole conversation. Repeat this check after every change to prompt assembly.

If the numbers miss that pattern, hunt for a cache-breaker, a change that stops the cached prefix from matching. Rule out two exceptions first. Input that is mostly unique per-request payload, such as a different shipping manifest on every call, can never cache. Misses can also be artifacts of concurrent batch requests. Neither is a breaker, and neither has a fix.